Web pages, screenshots and raw tool output can each swell a Claude API request with content the answer does not need. For page boilerplate, the web fetch tool offers dynamic filtering. For images bigger than necessary, use image resizing. For unfiltered tool results, Claude can make several calls from code and admit only the filtered outcome to its context. That last feature, credited in its documentation with a higher score and 24% fewer input tokens on agentic search benchmarks, is programmatic tool calling.